# Worked Example: A News Briefing in Cowork

Priya uses Cowork in Claude Desktop v1.21459.0 to prepare a one-page briefing on the bicycle industry. Four features from July 2026 come up along the way.

**Fetching pages.** Claude asks for permission to fetch a page from a trade site. The site-wide grant is available here, so the prompt defaults to "Allow all for this website", a change made in v1.21459.0 (2026-07-14). Priya presses Enter, which always answers "Allow once". Had the site-wide grant been unavailable, "Allow once" would have been the default as well.

**Visiting a publisher.** The task then uses Claude in Chrome on a news site, and a copyright-access notice appears in the session timeline. Version 1.19367.0 (2026-07-07) added this notice, which shows when Claude in Chrome first operates on certain news publisher sites.

**Adding an instruction mid-response.** While the response is still running, Priya types "Put the sales figures first." The ordinary Send button appears as she types, and sending queues her message. She does not look for a Queue button, because v1.21459.0 replaced it with this behavior.

**Reviewing the result.** Claude delivers the briefing as a Markdown file. It opens in the document editor, where releases before v1.21459.0 showed a plain-text preview. The document bar above the composer, the box where she types, displays a live word count, so she can check the length. She then uses the copy button on the same bar. Both the count and the button were added in v1.21459.0.